# Raw Audio and Video Data in the Zoom Video SDK for Linux

The Zoom plugin, a partner-built Claude plugin in the anthropics/knowledge-work-plugins repository, includes a Linux API reference for the Zoom Video SDK. That reference describes two classes that carry raw media: `AudioRawData` for PCM audio and `YUVRawDataI420` for video in I420 format.

## Audio

`AudioRawData` has five methods. `GetBuffer()` returns the 16-bit PCM buffer as a `char*`, and `GetBufferLen()` reports the buffer length in bytes. The sample rate in Hz comes from `GetSampleRate()`. `GetChannelNum()` gives the channel count, where 1 means mono and 2 means stereo. `GetTimeStamp()` returns an `unsigned long long`.

## Video

A `YUVRawDataI420` object can be read in two ways. `GetYBuffer()`, `GetUBuffer()` and `GetVBuffer()` each return one plane, while `GetBuffer()` returns the full YUV buffer and pairs with `GetBufferLen()`. An optional alpha channel is available from `GetAlphaBuffer()`.

The same object describes its frame. Dimensions come from `GetStreamWidth()` and `GetStreamHeight()`, and `GetRotation()` yields 0, 90, 180 or 270. `GetSourceID()` and `GetTimeStamp()` both return `unsigned long long`, and `IsLimitedI420()` returns a `bool`. Three further methods handle reference counting: `CanAddRef()`, `AddRef()` and `Release()`.

## The sink for video and share frames

`IZoomVideoSDKRawDataPipeDelegate` is the sink for video and share raw data. One of its two callbacks delivers a frame, and the other reports a status change:

```cpp
class IZoomVideoSDKRawDataPipeDelegate {
public:
    virtual void onRawDataFrameReceived(YUVRawDataI420* data) = 0;
    virtual void onRawDataStatusChanged(RawDataStatus status) = 0;
};

enum RawDataStatus {
    RawData_On,
    RawData_Off
};
```